Why is this trial being run, and what problem does it address? A protocol answers by stating the problem or question, which might mean describing who is affected, what disease they have, how it is currently treated where a standard of care exists, and where knowledge or available therapy falls short. It then gives the reason for the trial. In the NIH/FDA template for Phase 2 and 3 IND/IDE trials that the clinical-trial-protocol skill keeps as `FDA-Clinical-Protocol-Template.md` in the anthropics/healthcare repository, this material belongs in Section 2.1, Study Rationale.